**Q: I assumed the ai-governance-legal policy-starter skill fills in our thresholds, tool names and escalation contacts as settled text. Is that how it works?**

No. The policy-starter skill in Anthropic's claude-for-legal repository requires that every specific threshold, number, named tool, named vendor or escalation contact in the substantive rules be marked `[review]`, a flag showing that the user has to decide the point. The skill gives this example of a rule:

```
Confidential client data may not be entered into
[general-purpose consumer AI tools] `[review — list tools, or reference the
approved-tools list]`.
```

The rule itself is adapted from the cited model policies, while the list of tools stays flagged until someone at the firm or company settles it.